# How to get a typed object from Claude in Ruby

Structured outputs on the Claude API make Claude's response follow a JSON schema. The JSON outputs feature sets that schema through `output_config.format`. In the Ruby SDK, a model class stands in for the handwritten schema.

**1. Describe the fields.** Subclass `Anthropic::BaseModel` and declare each field with its type. Booleans use `Anthropic::Boolean`.

**2. Send the class with the request.** Pass it to `messages.create` as the format.

```ruby
client = Anthropic::Client.new

class ContactInfo < Anthropic::BaseModel
  required :name, String
  required :email, String
  required :plan_interest, String
  required :demo_requested, Anthropic::Boolean
end

message = client.messages.create(
  model: Anthropic::Model::CLAUDE_OPUS_5_6,
  max_tokens: 1024,
  messages: [{
    role: "user",
    content: "Extract the key information from this email: " \
      "John Smith (john@example.com) is interested in our Enterprise plan " \
      "and wants to schedule a demo for next Tuesday at 2pm."
  }],
  output_config: { format: ContactInfo }
)

contact = message.parsed_output
puts contact
```

From the class, the SDK derives a JSON schema and transforms it. The parsed answer then appears on `message.parsed_output` as a typed Ruby object.

**3. Name every key.** `ContactInfo` works because all four keys are spelled out. Any object in a schema needs the same treatment, since a map, dictionary, or record type gives Claude no listed keys to fill.

**4. Look at the stop reason first.** A refusal can cut a response short, and so can the token limit, which is 1024 in this request. Confirm how the response ended before relying on the parsed data.

**5. Validate what the API leaves unchecked.** String lengths are not enforced, and neither are some nonstandard schema keywords. If `name` has to fit a fixed-width database column, test its length in Ruby before saving it.